# Migration notes: moving a chat service from threshold compaction to on-demand compaction

Both kinds of compaction on Claude Platform use a `compaction` block holding a summary, but code written for one mishandles the other. These notes cover the move to on-demand compaction, a beta that uses the `compact-2026-09-04` header and a separate request with `"compaction": {"type": "summarize"}`.

**Stop relying on the API to prune.** Under threshold compaction, the block lands after the messages it summarizes and the API drops them. On-demand compaction puts the block first and leaves the removal of exactly those messages to the service.

**Expect only some pruning bugs to be loud.** Append-only history code leaves the old messages ahead of the block, which returns a 400 error with `compaction_block_misplaced`. Moving the block to the front without deleting anything is a worse repair: the request can succeed, and Claude is sent the summarized messages a second time. On models with preserved thinking, that invalidates the thinking inside those messages and after them.

**Write the trigger.** The service now chooses the moment. After each response, compute:

```python
conversation_tokens = response.usage.input_tokens + response.usage.output_tokens
```

This Python line includes output because the next request resends the reply. When prompt caching is on, `cache_read_input_tokens` and `cache_creation_input_tokens` join the sum. Compact once the total exceeds `COMPACT_AT_TOKENS` and a further turn is coming. Do not copy the 2,000 from Anthropic's sample, which is intentionally small; choose a limit close to the real input budget.

**Clean the summarization request.** Omit `context_management`, which cannot be combined with on-demand compaction on one request. Also omit `stop_sequences`, `output_config.format` (Ruby: `output_config.format_`) and any `tool_choice` of type `any` or `tool`. The API rejects these output controls because they would do nothing during a summary.